**`sha256_mismatch` and `sha256_malformed` in the Claude for Microsoft 365 add-in**

`sha256_mismatch` is a `reason` value in the Claude for Microsoft 365 add-in's OpenTelemetry warning record `Bootstrap skill failed to load`, sent when an admin-provisioned skill from a bootstrap endpoint fails to load. It says that the skill file does not match the `sha256` in the skill's entry. The file here is either the downloaded file or the decoded bytes of the entry's `content`. The similar value `sha256_malformed` reports a problem with the hash value itself: the entry's `sha256` is not 64 hexadecimal characters.